An accounting tool at a consulting firm saved October 2026's Claude costs per project and treated them as final. Weeks later, a fresh pull of the same month shows some cost under a different project and a different `cost_code` value.

In Claude Platform's Usage and Cost Analytics API (reports by project and project tag are in beta, header `analytics-usage-cost-2026-08-24`), a past month's split by project can be calculated again. This affects usage from before December 15, 2026 (UTC) that had no project assigned when it occurred. Such usage can move into a project for the first time, into another project, or into the rows with no project.

After a move, its tag value becomes the one that the new project had when the usage occurred, so totals by tag can shift too. The developer re-fetches those months before relying on saved splits. Usage assigned to a project when it occurred doesn't move.